**Containing prompt injection in the browser use tool**

With Claude's browser use tool (`browser_toolset_20260801`), a prompt injection is page content that tries to give Claude instructions of its own. Isolating Claude from sensitive data and actions limits what such an injection can reach. Some tasks can't avoid a logged-in session. In that case, use a dedicated low-privilege account, and keep human confirmation in place for any action that changes the account.